A subtitling studio's agent is pinned to `claude-opus-4-7` and drags along transcript files it finished with long ago. Does automatic clearing require a model upgrade? It doesn't: context editing (beta, header `context-management-2025-06-27`) on Claude Platform supports that model, and its `clear_tool_uses_20250919` strategy clears old tool results.

The supported models are:

- Opus: `claude-opus-5-6`, `claude-opus-5-5`, `claude-opus-5`, `claude-opus-4-8`, `claude-opus-4-7`, `claude-opus-4-6`, `claude-opus-4-5-20251101`
- Sonnet: `claude-sonnet-5-6`, `claude-sonnet-5-5`, `claude-sonnet-5`, `claude-sonnet-4-6`
- Haiku: `claude-haiku-5-5`, `claude-haiku-4-5-20251001`
- Fable: `claude-fable-5-2`, `claude-fable-5-1`, `claude-fable-5`
- Mythos: `claude-mythos-5-2`, `claude-mythos-5-1`, `claude-mythos-5`, `claude-mythos-preview`

If the studio later moves routine caption checks to `claude-haiku-5-5` or `claude-sonnet-5-6`, the feature remains available. Two of the IDs, for Claude Opus 4.5 and Claude Haiku 4.5, carry date suffixes.